`actor.ip_address`, `actor.user_agent` and `created_at` tie a Compliance API activity to non-identity data in a SIEM (security information and event management tool) such as Splunk, Datadog, Microsoft Sentinel or Cribl. The IP address joins to network, VPN and endpoint logs. The user agent joins to endpoint and device inventory and to the client app that made the request. The timestamp supports time-window correlation with any source. Read `actor.type` first, since some actor types, including `anthropic_actor` and `scim_directory_sync_actor`, have no IP address or user agent.